The campaign-plan skill in Anthropic's Marketing plugin sorts marketing channels into three types for Claude to consider when building a channel strategy:

- **Owned**: blog, email, website, social media profiles
- **Earned**: PR, influencer partnerships, guest posts, community engagement
- **Paid**: search ads, social ads, display, sponsored content, events

Channels are recommended from these groups on the basis of the campaign's audience and goal.